**`id` and `caller` on browser tool use blocks (Claude Messages API)**

The `id` and `caller` fields appear on the Claude Messages API's tool use blocks for the browser actions `file_upload`, `find`, `form_input` and `get_page_text`. An `id` is a string that matches the pattern `^[a-zA-Z0-9_-]+$`, so it consists of one or more letters, digits, underscores or hyphens. The `caller` field has the type `ToolUseCaller` and records which party invoked the tool call: either the model directly, or a server tool acting on the model's behalf.

```
id: string
  pattern: ^[a-zA-Z0-9_-]+$
caller: ToolUseCaller
```